**Newest sign-ups first, or newest changes first**

Seeing the most recent Claude Academy sign-ups at the top takes no parameters at all: a bare `GET /v1/organizations/academy/enrollments` call to the Admin API sorts by `created_at`, the time a member first enrolled, in `desc` order. Nothing on this endpoint is required. Putting the most recently updated enrollments first means setting `order_by` to `updated_at`, and reversing either sort means setting `order` to `asc`.